**Code review: refund tools for a Claude Managed Agents session**

*Context:* the pull request adds two custom tools to an agent on Claude Managed Agents (beta, header `managed-agents-2026-04-01`) with async tools, so the agent calls tools from scripts. One tool asks a manager for approval. The other issues a refund and accepts a payee, an amount and an "approved" flag from the agent.

**Comment 1: The approval tool gates nothing.** With async tools the agent keeps working while a call waits on us. Asking a person through a custom tool leaves the agent's other work running, so the refund could be paid before the manager replies. The gate belongs on the action. The two ways to place it there are to set `always_ask` on the tool that performs the action or to check the approval inside our own code that performs it.

**Comment 2: Remove the "approved" flag.** It comes from the agent. Our approval records should be written from what the approver does, never from a value the agent supplies.

**Comment 3: Remove the payee and amount inputs.** The values for a risky step should come out of our own records. Let the refund tool take only the refund's ID, then look up who gets paid.

**Comment 4: The approval tool's result is not evidence.** The design treats a result saying "approved" as proof that a person agreed. A script can send that result on its own. In any environment, all it needs is a call able to use a credential that the API accepts for `user.custom_tool_result`. If we run in a self-hosted sandbox, any code with use of the worker's credential can send it too.

Requested change: the refund handler receives an ID, confirms that our records show the approver's consent for that ID, and only then pays.